A task with one obvious output gains too little from a planner model and a team of worker models to warrant the extra complexity. An application that must respond quickly has a different problem: each additional API call brings overhead. Both situations appear in the Claude Cookbook's December 19, 2024 list of when not to use the orchestrator-workers pattern, the design where a central LLM decides on subtasks and delegates them to other LLMs.